**Which switches give a labels-only setup in Inference hooks, where no document text reaches us?**

Two switches must be off. With **Check files** (beta) turned on for your Claude Enterprise organization, keep **Send file content** off, which is its default, so file frames hold no bytes or text. Then turn off **Check prompts and tool calls**, which defaults to on, because prompt frames can carry text extracted from an allowed file.

The second change narrows what your AI security server covers. It stops receiving members' prompts, tool calls, and text that an app puts in a message, so it checks none of them. Organizations on a HIPAA-ready Enterprise plan, and a few other organization types, can't use the file settings or turn that switch off.